Windows users who want Anthropic's agentic coding tool are pointed first to a one-line PowerShell command. Running the line below is the recommended Windows route to installing Claude Code:

```powershell
irm https://claude.ai/install.ps1 | iex
```

WinGet is listed as another Windows option in the Claude Code README, while the PowerShell script is the one that carries the recommended label.